**Q: Honestly our keep-recent-turns summarizer works well for users. Am I being irresponsible if I leave it alone under preserved thinking?**

Not at all; keeping it is a valid decision on the Claude API. The retained turns carry thinking produced with the full history, so that thinking fails the check, and the same applies to background compaction. You have two ways to live with it. Strip thinking from the retained turns deterministically and record the strip, or send `drop_block` and let the API discard the mismatched blocks. Both lose identical reasoning; one is explicit, the other is a single field. Measure what the scheme costs by running your eval with `drop_block` in the eval runner's configuration, then write the decision down.